# Migration notes: moving a Rust call from `create()` to `create_stream()`

A Rust service has been calling the Claude API with the SDK's non-streaming `create()` and logging token usage from each response. A new feature needs longer answers, so the team raises `max_tokens` to 30,000, and the calls begin to fail. These notes explain the change that fixes them.

## Why the old call stopped working

With the default timeout, the Claude API Rust SDK's `create()` fails whenever `max_tokens` is above 21,333. The failure comes before sending, so the request never leaves the service. A limit of 30,000 is over that line, and requests of that size should be streamed.

## Step 1: swap the method

The streaming form of the call is `client.messages().create_stream(params)`. It yields a stream of events rather than one finished response.

## Step 2: keep a complete message available

The logging code depends on a whole message with usage figures. Adding `accumulate()` ahead of `.await` tells the stream to build that message too, and `final_message()` returns it.

```rust
let params = params.max_tokens(30000);
let mut stream = client.messages().create_stream(params).accumulate().await?;
let message = stream.final_message().await?;
println!("{} output tokens", message.usage.output_tokens);
```

## Step 3: check the usage logging

The value from `stream.final_message().await?` is the complete message, and usage is part of it. The number of tokens that Claude generated is read from `message.usage.output_tokens`, so the service can go on recording it after the move to streaming.